A used-book marketplace needs descriptions for its entire back catalog, and every request repeats the same house style guide. The developer's script loops through listings one at a time and guesses request sizes from character counts.

Claude Models on Google Cloud (Anthropic managed) supports features suited to large or repeated work like this. Batch processing fits the catalog run. Token counting replaces the guesswork. Prompt caching fits the repeated style guide. Fast mode is also supported.

Prompt caching on this offering covers:

- the 5-minute duration, which is the default
- the 1-hour duration
- automatic caching
- explicit cache breakpoints
- cache diagnostics

None of these features is marked beta. The developer should confirm model support for each, fast mode included, in the **Availability** section of its page.